"The agenda lives in our booking system. How do I get it into Claude without exporting a file?" asks Dmitri, a backend developer whose company runs an MCP server. The answer is an MCP resource, data that people attach to a message, written here with version 2 of the MCP Python SDK:

```python
@mcp.resource("agenda://spring-workshop", mime_type="text/markdown")
async def spring_workshop_agenda() -> str:
    """Start and end time of each talk at the spring workshop."""
    response = await api.get("/events/spring-workshop/agenda")
    response.raise_for_status()  # stop if the booking system returns an error
    return response.text
```

The decorator supplies the address and the MIME type. The docstring describes the data. Inside, `api.get()` asks the booking system for the agenda, `raise_for_status()` halts the function if that system answers with an error, and the last line returns the agenda's text. Since nothing here checks who is asking, Dmitri should add it only if everyone who can connect may see the agenda.